**I believe the Speko plugin includes a tool for revoking an OAuth grant. Is that correct?**

Yes. The Speko plugin's Claude marketplace listing shows two tools under the `agent_access` prefix:

```
agent_access.overview
agent_access.oauth_grant.revoke
```

The second, `agent_access.oauth_grant.revoke`, is the revoke tool you have in mind, and the first, `agent_access.overview`, is named as an overview of agent access. For context, OAuth is also how you connect the plugin: the listing says you sign in once with OAuth and have no API keys to paste.